If none of your Claude Code settings says whether Claude may send push notifications to your phone, Claude Code falls back to the choice saved to your account, and to `false` if nothing was saved there. To state the choice in a file, write a Boolean under `agentPushNotifEnabled`, such as `{"agentPushNotifEnabled": true}`. User, project, local and managed settings files all accept it. A value that an older Claude Code version stored in `~/.claude.json` is still read too.